**What a Claude Managed Agents session keeps, and what it takes with it**

Three kinds of data touch a Managed Agents session, and each has a different lifetime. The code below uses the TypeScript SDK.

The first is the mounted copy of a file. When a session is created with a file in `resources`, the platform makes a copy that is scoped to that session and has an ID of its own:

```ts
const uploaded = await client.beta.files.upload({ file })
const session = await client.beta.sessions.create({
  /* ... */
  resources: [{ type: 'file', file_id: uploaded.id, mount_path: '/data.csv' }],
})
// session.resources[0].file_id !== uploaded.id
```

This copy needs no cleanup from the client, because it is garbage-collected along with the session.

The second is the upload itself. It is independent of the session, and the session's garbage collection does not reach it. The original file remains until the client removes it with `files.delete(uploaded.id)`.

The third is the conversation. Prompts and messages are written to the session's event history, the record of events that `events.list()` returns. They are also included in compaction summaries. The text of a system prompt or a user message therefore shows up in more than one place after it is sent.

That persistence decides where credentials may go. An API key written into a system prompt or a user message is stored durably and stays readable via the API for the life of the session. A developer who wants the agent to use a key has to deliver it some other way, because prompts and messages must never carry one.